A law student who wants gentler guidance while briefing a case can get an explanation of what a good brief looks like, structural prompts, and a walk through each part, but not a finished brief. Claude waits for the student to write the content. This is explain-to-me mode of `/law-student:case-brief` in anthropics/claude-for-legal's law-student plugin, which differs from drill-me mode in tone while keeping the same scaffolded workflow, where the student fills in a template.